Bartek, an infrastructure lead at a mapping company, was handed a ticket: register an outside storage entry with the company's Anthropic organization from Go, then confirm that it shows up among the others.

The Anthropic Go SDK handles organization external storage through the beta service `client.Beta.Organization.ExternalStorage`. Its six methods are `New`, `List`, `Get`, `Update`, `Delete` and `Activate`. Bartek's ticket needs the first two: `New` sends POST /v1/organizations/external_storage, and `List` sends GET to the same path.

```go
var params anthropic.BetaOrganizationExternalStorageNewParams // fill in
storage, err := client.Beta.Organization.ExternalStorage.New(ctx, params)

var listParams anthropic.BetaOrganizationExternalStorageListParams
page, err := client.Beta.Organization.ExternalStorage.List(ctx, listParams)
```

`storage` is a `*anthropic.BetaExternalStorage`, and `page` is a `*pagination.PageCursor[anthropic.BetaExternalStorage]`. The variable `client` is the SDK client and `ctx` is a `context.Context`.